`Enter` and `r` are the two approval keys on the **Recently blocked** tab of `/permissions`, where Claude Code's terminal interface lists actions blocked by the auto mode classifier. `r` approves for a retry, and `Enter` approves for later. Using `Enter` on one row and `r` on another in the same visit leaves the `Enter` row on the tab, and Claude isn't told about that action. Approve that row on your next visit, or press `r` on both rows.